An engineer writing a meeting-notes tool has the Zoom caption controller in hand, but no text reaches his code. In the Zoom Meeting SDK for Windows, an app receives caption events through a listener that it registers with `IClosedCaptionController::SetEvent(listener)`, and it checks that the returned `SDKError` equals `SDKERR_SUCCESS`. The Zoom plugin's Windows example uses its own class, `ClosedCaptionControllerEventListener`, which implements `IClosedCaptionControllerEvent`. Its constructor takes two lambdas. The first is the transcription callback, given the text and a speaker ID. The second is the manual caption callback, given the text and a sender ID.

```cpp
// g_captionController is the IClosedCaptionController*
// g_captionListener is a ClosedCaptionControllerEventListener*
g_captionListener = new ClosedCaptionControllerEventListener(
    [](const std::wstring& text, unsigned int speakerId) {
        std::wcout << L"Speaker " << speakerId << L": " << text << std::endl;
    },
    [](const std::wstring& text, unsigned int senderId) {
        std::wcout << L"Caption: " << text << std::endl;
    }
);

SDKError err = g_captionController->SetEvent(g_captionListener);
if (err != SDKERR_SUCCESS) {
    std::cerr << "Failed to set caption listener: " << err << std::endl;
    return;
}
```